**Q: I use Claude Code with Amazon Bedrock and never exported `AWS_REGION`. My region is in my `~/.aws` config, so I'm assuming Claude Code picks it up from there. Am I right?**

You are, provided you run Claude Code 2.1.172 or later. That release made Amazon Bedrock read the AWS region from the `~/.aws` config files when the `AWS_REGION` environment variable isn't set. The lookup matches AWS SDK precedence. Note the condition: the config files are consulted when `AWS_REGION` is unset. To confirm which place supplied the region, run this command inside Claude Code:

```
/status
```

Since 2.1.172, its output shows where the region came from.